An IT consultant is helping a small advisory office through first-run setup. CAIS is connected, but when the demo question goes out, the assistant replies that its material doesn't cover the topic. She asks what the setup should display now.

Under the CAIS onboarding rules in Anthropic's Claude for Financial Advisors plugin, there is nothing to show in that case. The example depends on CAISey, CAIS's assistant, answering "What is an interval fund, and how do its repurchase windows work?" from CAIS IQ, CAIS's education content. The file `providers/cais/new-advisor-example.md` notes that CAISey has answered that way where CAIS held no CAIS IQ content. The rules also have Claude ask the question once and nothing after it, so no second question follows.